**Q: What shape do I send back to Claude after an MCP tool call returns? Python.**

Build one `tool_result` dict per call, as the Model Context Protocol (MCP) Python client tutorial does:

```python
tool_results.append(
    {
        "type": "tool_result",
        "tool_use_id": tool_use.id,
        "content": tool_result_content(result),
        "is_error": bool(result.is_error),
    }
)
```

Here `tool_use` is the block in which Claude requested the call, and `result` is what the Python MCP SDK's `call_tool` returned. `tool_result_content` is the tutorial's own helper, which converts MCP content blocks into Messages API content. Once all calls of the turn have run, append the assistant message first and the collected results second:

```python
self.messages.append({"role": "assistant", "content": response.content})
self.messages.append({"role": "user", "content": tool_results})
```

`response` is the Messages API reply that held the `tool_use` blocks.